`GET /v1/organizations/analytics/cost` is the Usage and Cost Analytics API endpoint that gives a Claude Platform organization its dollar profile, a breakdown of spend. Query it over the same date range as the matching read of `GET /v1/organizations/analytics/usage`, with three groupings:

```
GET /v1/organizations/analytics/cost
  group_by[]=model
  group_by[]=cost_type
  group_by[]=token_type
```

Sum the `amount` field across the returned rows. That field is expressed in cents, not dollars.